# Worked Example: Filtering One Day of DIBBS

DLA DIBBS, the Defense Logistics Agency bid board, carries a high volume of mostly commodity solicitations with short turnarounds. The grant-rfp-writer skill in Anthropic's Small Business plugin links it to a workflow of 50 bids a week in under two hours a day, which it says holds up only with a brutal filter and fast qualification. The skill screens the feed before anything reaches the owner, cheapest checks first:

1. **Eligibility category:** entity type and set-aside status, which removes most of the list instantly.
2. **NAICS or program area:** whether this is the work the organization does.
3. **Geography:** place of performance or service area.
4. **Dollar size:** floor and ceiling, measured against realistic capacity.
5. **Deadline feasibility:** a good fit due in four days that also requires portal registration is a no.
6. **Incumbent presence:** a recompete (existing work bid out again) with a happy incumbent is usually a no.

Claude is told to report the counts, since an owner trusts a filter only when its discards are visible. The skill's sample report reads:

```
DIBBS, Jul 24: 312 solicitations
  → 47 in your NAICS
  → 19 small-business set-aside
  → 11 within your size range
  → 4 with feasible deadlines
  → 2 recommended for full go/no-go review

Cut for deadline: 5 (all due within 3 days)
Cut for size: 8 (over USD 2M, above your bonding)
```

Near-misses are shown once a week, not daily. The skill treats recurring cuts as strategic information: if bonding capacity eliminates eight bids a week, that should be raised as a business decision.